The `ai-tool-handoff` skill, part of the corporate-legal plugin in Anthropic's `claude-for-legal` repository, lists its triggers in its description. It is meant to be used when the user says "send to Luminance", "bulk review" or "AI extraction". It also applies when another skill in the plugin, `diligence-issue-extraction`, hits a high-volume category of documents. Luminance is one of the bulk-review tools, along with Kira, to which the skill hands clause extraction.